How does a Go service end up on a particular Claude API version? No request goes out without one, and with the Anthropic Go SDK the choice follows from a release date: the service gets whichever API version was current at the time its SDK's major version came out. If the service needs a newer API version, the step to take is a major version upgrade of the Anthropic Go SDK.